`BetaBrowserNavigateInput` delivers `url` and `tab_id` to the `navigate` member of a custom driver for Claude's browser use tool (beta toolset, Python and TypeScript SDKs). The `url` is `"back"`, `"forward"`, `"reload"`, or an address that the URL policy allowed, left as Claude wrote it, possibly without a scheme. Anthropic's example backend adds `https://` in that case, matching its policy. The member answers with `url`, `status`, and `title`.

```python
page = self.backend.goto(input.url, input.tab_id)
return BetaBrowserNavigateResult(
    url=page.url, status=page.status, title=page.title
)
```